Suppose an agent runs in a self-hosted Claude Managed Agents environment and its web access tools need to be narrowed or switched off. A self-hosted environment does not limit `web_search` or `web_fetch`, so the control belongs in the agent toolset. To restrict one tool by domain, use `allowed_domains` or `blocked_domains`; to shut the tool off, use `enabled: false`. The same toolset settings are available in either environment type of this beta API.